An old laptop has sat in Dmitri's desk drawer for weeks, yet the entry for it among his Claude logins shows a recent date. Dmitri, a sales manager, assumes the date can only mean that somebody opened Claude on it.

The field he is reading is called Updated in Claude's Active sessions list, or Last active in the updated Settings layout. It records when the session was last used or when it was modified by a policy change, so the date has two possible causes. He finds it under Settings > Account, beside each entry's device, browser and location. Since he no longer needs that laptop's session, he can also end it through the three-dot menu (⋮) and "Log out," which logs the device out of his Claude account but not out of Claude Code.